Credentials can be supplied session by session when Claude Code cloud sessions execute on infrastructure that an organization operates. Each task a developer starts counts as one session, and a runner program inside the network executes it. A way to hand such a session its own credentials is a wrapper script, one of the customization options for self-hosted environments. This applies on Team and Enterprise plans, where self-hosting is a public beta that an organization has to turn on.